A consultant is helping a client whose inventory-management agent loses Claude's reasoning between turns. The client emails a file of captured Claude API requests, and the consultant replays them with her own firm's API key. Thinking blocks are dropped, but no cause comes back.

The key is the problem. Preserved thinking checks `thinking` blocks that are sent back from earlier turns. When a conversation captured in one organization is replayed from another, its blocks still get dropped, yet the drop is not diagnosed. The result reveals nothing about whether the client's harness, the code that assembles each request, is editing the history.

For a replay that can be interpreted, the requests must be sent with an API key belonging to the organization that produced the capture, which here is the client's.